**S&P Global integration: competitors and business relationships**

The S&P Global integration gives Claude access to comprehensive market data, including competitive context for a company. A user can ask Claude to identify the company's main competitors from SEC filings, retrieve those competitors' revenue growth and operating margins for comparison, and pull the company's key business relationships, including major customers and strategic partners. The integration has to be enabled, and using S&P Global data may require a separate subscription or API key from the provider.